Two colleagues compare screens. Jonas sees a short note flash at the bottom of his `claude` session when background jobs wrap up, while Mei, who keeps animation to a minimum, never does.

The note is the finished count, part of the `←` footer hint for agent view, Claude Code's research-preview screen for background sessions. When background sessions finish successfully while none wait on input, the footer briefly shows how many finished, such as `← 2 done` for two. The waiting count, such as `← 2 agents`, also changes color briefly when it goes up or down and when a background session finishes successfully.

Mei has `prefersReducedMotion` turned on, which removes both the color change and the `done` count. Screen reader mode goes further and hides the `←` hint along with its counts.